**I heard self-hosted Claude Managed Agents 0.20.0 wants a new beta header, so I'll add it to my client's default headers today. We're on 0.17.0. Sound right?**

Change two parts of that plan. Add `self-hosted-2026-12-01` to the `anthropic-beta` header of each affected request, not to your client's defaults. And because you run 0.17.0 or earlier, add it only after the upgrade.

The beta is needed for four read routes under `/cma-server/`:

- `sessions/{id}/sandbox`
- `sessions/{id}/egress`
- `environments/{id}/sandbox_options`
- `admin/model_requests/{message_id}`

On 0.20.0, each of these reads returns a `400` error when the value is missing. Deployments that upgrade from 0.18.0 can make the change before the maintenance window.